**Who should be allowed to edit central settings**

A CTO at a growing agency wants to hand routine configuration to a new intern. It looks like filling in forms, so he sees little risk in granting broad access.

Several Enterprise Admin Console settings for Claude Code can run a command on a developer's computer, in some cases without asking the developer:

- On the **Connection** page: **AWS profile name**, **AWS config directory**, **GCP credentials file path**, and **Helper script**
- On the **Telemetry & updates** page: **OTLP headers helper script**
- In the console's JSON: `hooks` and `statusLine`

Whoever edits these can cause programs to run on the team's machines. The CTO should give the Owner role only to people he trusts to run programs on developers' computers. The same test applies to any other access to the **Desktop 3P** pages, the **Claude Code** page, or groups' policies.